Format specification, prefilling, examples and retrieval grounding are the four prompting techniques that Anthropic names for more consistent Claude output. Specifying the format means defining the exact layout in the prompt. Prefilling means writing the start of the `Assistant` turn in the wanted format. Constraining with examples shows Claude samples of the desired output, and grounding bases answers in retrieval. Prefilling carries a model limit: it is not supported on Claude 4.6 and later models or on Claude Mythos Preview.